**`/config` toggle keys in Claude Code**

`/config` in Claude Code got new key behavior in version 2.1.183, released June 19, 2026. After that change, Enter and Space both changed the selected setting, so either key could be used for a toggle. Esc took on a different job as well: it saved the changes and closed `/config`, where earlier versions had reverted them.